**Returning web search results from a Managed Agents custom tool**

A custom tool that produces a web search result can hand it to a Managed Agents session (beta, Claude API) as a block with the page's URL in `source`, its `title`, a `content` array of `text` blocks, and a `citations` object whose `enabled` boolean controls citations for that result. This block's type is `search_result`. It sits in the optional `content` array of a `user.custom_tool_result` event, which can also carry plain text, images given as base64 data or a URL, and documents given as base64 data, text or a URL.